`web_fetch_20260209`, `web_fetch_20260309` and `web_fetch_20260318` are `type` values for the web fetch tool in the `tools` array of the Claude Messages API. All three use the name `web_fetch`. They have ten optional fields in common: `allowed_callers`, `allowed_domains`, `blocked_domains`, `cache_control`, `citations`, `defer_loading`, `max_content_tokens`, `max_uses`, `strict` and `url_sources`.

```json
{
  "type": "web_fetch_20260209",
  "name": "web_fetch",
  "max_uses": 3,
  "max_content_tokens": 10000
}
```